**Why two Claude Enterprise plugins can share a name**

A plugin inventory pulled from the Claude Enterprise Plugins API can contain the same plugin name twice, as long as the two plugins live in different marketplaces. Duplicates are ruled out only inside a single marketplace. The inventory can also show a different name than it did on an earlier run, which happens when a member renames their own plugin in claude.ai; plugins owned by the organization keep the same value. Both behaviors concern the plugin object's `name` field, which is separate from its `plugin_`-prefixed `id`.